Every quarter, Helen makes backup copies of whatever her publishing house keeps in its software tools. For Claude Enterprise, her first idea was to ask each editor to save their own material into a shared folder, which would mean chasing forty people.

Claude Enterprise supports exporting organization data in bulk, so Helen can skip the round of emails. A bulk export takes out data for the organization as a whole, and it is meant for three purposes: compliance, migration, or backup. Her quarterly copy is the backup case, and the same feature applies if the company ever needs its data for a migration.

A related option exists for teams that want software to do the retrieving. The Claude Enterprise Compliance API offers programmatic access, and conversations are exportable through it.